No credential has to be ready at the moment you create an OAuth app for signing in with Claude (beta). For a public client, which never sends one, clicking **Create** completes the Claude Console form. For a confidential client, whose back end authenticates the app, the closing clicks are **Continue** followed by **Skip for now**. The client secret or signed-JWT settings come afterward, on the app's **Client authentication** tab.